**Q: I'm used to building Boolean searches for legal research. How should I phrase a query for the CoCounsel Legal plugin in Claude?**

Write it as an ordinary question or request. The CoCounsel Legal plugin, which runs Westlaw Deep Research in Claude, expects natural language, and its README in Anthropic's claude-for-legal repository lists Boolean search queries among the things not to use it for. A Boolean query strings keywords together with logical operators, whereas this tool wants the issue stated in a sentence. The README's sample prompt shows the style: "Research how California courts have treated non-compete agreements for executive employees since 2020." That sentence names the jurisdiction, the legal issue and the time period in plain words.